**Troubleshooting Enterprise Frontier Safeguards setup in the Claude Console**

These entries cover Enterprise Frontier Safeguards (EFS), in beta on Claude Platform.

**My bucket can't be selected while I create a workspace.**
Whether it lives on Amazon S3 or Google Cloud Storage, a bucket becomes usable by workspaces only when **Test setup** has passed. Check that result. If the bucket passed and still can't be selected, contact your Anthropic account team. Do the same if workspace creation doesn't finish.

**The Console won't create the EFS workspace without storage.**
This is expected. A bucket must be chosen under **Sealed Safety Data storage**, the setting that decides where Anthropic sends prompts, responses and model reasoning.

**Objects arrive in that bucket, but nobody can read them.**
Sealed Safety Data is encrypted in Anthropic's format and is unreadable to your team wherever it is stored.

**The EFS card says Ineligible.**
Read the tooltip on the badge, which explains the cause and what to do. Note also that the card can't be selected for the Default Workspace, and that a workspace handling protected health information must stay off EFS.

**No Safety Cases reach our reviewers.**
Look at **Safety Case and Transcript storage**. When it reads **Not copied to your storage**, Safety Cases come to you only if the organization has access to the Safety Cases API. The setting is optional and can still be pointed at your bucket after setup.

**Some requests have no Transcript.**
Check whether the Compliance API was off when they were sent. Such requests have no Transcript and can't be reviewed afterward, so keep the Compliance API on.